**Managing your own encryption keys in Claude**

An organization that wants to manage encryption keys itself has that option for one Claude feature named in an Anthropic changelog entry: artifacts. The wording was "Artifacts now support customer-managed encryption keys." Anthropic made this addition together with the release of Claude Docs, Claude Slides, and Claude Design from beta, when those three products became available on every plan, including Free.